An allow entry, a Claude Tag Bundle rule that lets requests through, should not be added for requests that a Bundle credential already matches. In an Anthropic-hosted environment, a request that matches both usually gets the credential. In some Slack channels, such as those with channel-only access, the request can go out without it. A channel-only channel can't use credentials from its workspace or a wider level. The Claude Tag API that manages these entries is in beta and open to Claude Enterprise organizations only.